**Code review: per-team model ids in `gateway.yaml`**

This change to a Claude apps gateway configuration is meant to route the platform team's Claude Code traffic to its own Amazon Bedrock application inference profile, which serves `claude-opus-4-8`, so that AWS bills the team separately.

```yaml
models:
  - id: platform-model
    upstream_model:
      bedrock: arn:aws:bedrock:us-east-1:123456789012:application-inference-profile/abc123
managed:
  policies:
    - match: {groups: [team-platform]}
      cli: {availableModels: [platform-model], enforceAvailableModels: true}
```

**What is right.** A dedicated entry under `models`, mapped through `upstream_model` to the team's profile ARN, is the correct shape for per-team billing. The policy under `managed.policies` is also well formed: it matches the identity provider group `team-platform`, lists the ids that the group may use in `availableModels`, and sets `enforceAvailableModels: true`. The gateway applies that list to every request.

**Comment 1: rename the id.** The name `platform-model` doesn't contain the id of the served model. The gateway's own spend meter relies on that id to price requests, so include it, as in `platform-claude-opus-4-8`, and update the policy to match.

**Comment 2: add a catch-all.** Any developer outside `team-platform` currently matches no policy. Such a developer gets every model in the catalog, including the platform team's id, and can bill that team's profile. End the list with a `match: {}` entry that allows only the ids intended for everyone else.

The revised file:

```yaml
models:
  - id: platform-claude-opus-4-8
    upstream_model:
      bedrock: arn:aws:bedrock:us-east-1:123456789012:application-inference-profile/abc123
managed:
  policies:
    - match: {groups: [team-platform]}
      cli: {availableModels: [platform-claude-opus-4-8], enforceAvailableModels: true}
    - match: {}
      cli: {availableModels: [claude-opus-4-8, claude-sonnet-4-6], enforceAvailableModels: true}
```